# Choosing a First Project for Claude Fable 5

Teams that adopt Claude Fable 5 often begin by rerunning the tasks they gave to earlier models. A better starting point sits at the top of your difficulty range. Choose a task harder than anything you would have assigned to a prior model, then let Claude Fable 5 handle three stages: scoping the work, asking clarifying questions, and carrying it out.

A hard task is often a long one, and long tasks need a checking routine that the prompt spells out. There are two broad ways to check work. In self-critique, the agent that produced the work reviews it. With a verifier subagent, a separate agent starts from a fresh context and compares the work with the specification. For Claude Fable 5, the separate, fresh-context verifiers tend to do better than self-critique. This instruction sets up the routine:

```text
Establish a method for checking your own work at an interval of [X] as you build. Run this every [X interval], verifying your work with subagents against the specification.
```

Replace the bracketed placeholders with the interval that suits your project.

Before the run starts, look at the prompts and skills (reusable instruction sets) that you plan to carry over. Those written for prior models are frequently too prescriptive for Claude Fable 5 and can lower the quality of its output. Compare the model's default performance with its performance under the older instructions, and consider deleting an instruction when the default is better.